**`billing:attribution offline_access`: the two-part scope**

`billing:attribution offline_access` is the scope string that asks for a refresh token in Linked billing, part of the Claude Platform OAuth beta. Its first part, `billing:attribution`, is the Linked billing scope and can be sent alone. Its second part adds the refresh token, and it works only for an app that has **Offline access** turned on. Not every app needs the longer form: that depends on how the app's back end bills customers.

```json
"scope": "billing:attribution offline_access"
```